**Q: I manage client relationships and my colleague advises issuers on ratings. I assumed Moody's Credit MCP has something for both of us. True?**

Yes, the Claude marketplace listing for Moody's Credit MCP names both roles among its six uses. Under relationship management, the product is used to quickly evaluate credit health in order to support informed engagement and credit structuring. Under ratings advisory, it is used to align issuer details with ratings methodologies and peer benchmarks. Your use is about gauging credit health to inform engagement and structuring, and your colleague's is about setting an issuer's details against methodologies and peers.